Every night, a batch job at a real-estate agency has Claude draft property listings one after another. The operator wants the console to show activity during each draft. The job is plain blocking Java with no futures or callbacks, and the developer wants to keep it that way.

Synchronous streaming in the Anthropic Java SDK suits this job. On the default client, which is synchronous, `createStreaming` returns a `StreamResponse<RawMessageStreamEvent>`. The type lives at `com.anthropic.core.http.StreamResponse`, and each `RawMessageStreamEvent` is one chunk of the response. Open it in a try-with-resources block and read the chunks through `stream()`:

```java
import com.anthropic.core.http.StreamResponse;
import com.anthropic.models.messages.RawMessageStreamEvent;

try (StreamResponse<RawMessageStreamEvent> streamResponse = client.messages().createStreaming(params)) {
    streamResponse.stream().forEach(chunk -> IO.println(chunk));
    IO.println("Listing finished");
}
```

Here `client` is an `AnthropicClient` and `params` is a `MessageCreateParams`. `IO.println` follows JDK 25 style, so on an earlier Java version write `System.out.println`.